Five attempts, 60 seconds apart, are the defaults that the Zoom plugin's Linux transcription bot guide in anthropics/knowledge-work-plugins uses when a bot fails to join a Zoom meeting. The values are the parameters `max_attempts = 5` and `retry_interval_ms = 60000`. No wait follows the final try; the code logs the failure and returns false.

```cpp
std::cerr << "[JOIN] Failed after " << max_attempts << " attempts" << std::endl;
return false;
```

The guide lists this under its production patterns as the function `joinMeetingWithRetry(int max_attempts = 5, int retry_interval_ms = 60000)`.